# Troubleshooting a Concept: "Isn't MCP Just Tool Use?"

**Symptom.** A developer who already knows tool use with Claude reads about Model Context Protocol (MCP) and concludes that MCP Servers are the same thing under a new name.

**Diagnosis.** This is a common misconception. The two concepts are complementary, but they are different, and each answers its own question.

- *Tool use* concerns how Claude actually calls tools.
- *MCP Servers* provide the tools to be called, as pre-built tool schemas and functions.

**Correction.** MCP is a communication layer that gives Claude context and tools without requiring the developer to write a mass of tedious integration code. Its real subject is who does the work of creating and maintaining the tool implementations. An application that adopts MCP still relies on tool use, and the thing that changes is where the tools come from.

**A related confusion.** The same developer may ask how an MCP Server differs from calling a service's API directly. The answer again comes down to authorship. With a direct API call, the developer writes the tool definitions personally. With an MCP Server, the schemas and functions are already defined, and that implementation work is saved.

**A quick way to sort the terms.**

| Question | Concept that answers it |
|---|---|
| How does Claude call a tool? | Tool use |
| Who built and maintains the tool's schema and function? | MCP |

**What MCP adds in practice.** MCP Servers open up sophisticated integrations that the developer does not need to build or maintain. The application gets the power of tool use with much less development overhead.